`fastModePerSessionOptIn`, the Claude Code setting that makes each person run `/fast` in every session where they want fast mode, doesn't delete anything. Claude Code leaves the saved `fastMode` key in each person's user settings file, `~/.claude/settings.json`. Turning `fastModePerSessionOptIn` off therefore brings back the normal behavior: new sessions on a supported model start with fast mode on for people who have `fastMode: true` saved. On Fable 5.2, that still depends on having turned fast mode on while using Fable 5.2.